The token exchange in Zoom's OAuth 2.0 flow turns an auth code into an access token. The Zoom plugin's authentication reference, in Anthropic's knowledge-work-plugins repository, shows it as a POST to `https://zoom.us/oauth/token`:

```bash
curl -X POST "https://zoom.us/oauth/token" \
  -H "Authorization: Basic {base64(clientId:clientSecret)}" \
  -d "grant_type=authorization_code&code={authCode}&redirect_uri={redirectUri}"
```

The `Authorization` header uses Basic authentication with the client ID and client secret, joined by a colon and base64-encoded. The body sets `grant_type` to `authorization_code` and passes the code and the redirect URI.